Asking Claude for Android to "Find nearby parks for jogging" triggers a request for location access if none has been granted, and asking about step counts triggers a request for the specific health categories involved. Both prompts appear because two features need the user's permission: Location and Maps, and Health Connect. The location tool is currently closed to Team and Enterprise members. The Health Connect beta covers only US users on Android 14 or later with Pro, Max, or Ultra plans.